The Consensus connector, which links Claude to peer-reviewed scientific literature, provides eight tools according to its Claude marketplace listing. They are `search`, `create_thread`, `add_to_thread`, `get_thread`, `find_threads`, `get_full_text`, `get_references`, and `get_citations`. Four of the eight names include the word "thread" or "threads," and four of them begin with `get_`.